**The `plugin_id` path parameter**

`plugin_id` is the single path parameter of Delete Plugin, the Claude API endpoint `DELETE /v1/organizations/plugins/{plugin_id}` in the Plugins API for Claude Enterprise organizations. Its type is string, and its value is the ID of the Plugin to delete. Plugin IDs carry the prefix `plugin_`, as in `plugin_01JyHfbRkZvD1gW7oTqXc3Ne`. The Plugin identified this way is removed permanently with every version it holds.